**`allowedHosts` in `createMcpExpressApp()`**

The `allowedHosts` option of `createMcpExpressApp()`, from the MCP TypeScript SDK, lists hostnames that the function's DNS rebinding protection accepts in the `Host` header. While testing a local server with Claude through a tunnel, pass the tunnel's hostname in it, substituting that hostname for `abc123.example.com`:

```js
const app = createMcpExpressApp({ allowedHosts: ['localhost', '127.0.0.1', 'abc123.example.com'] });
```

Keep authentication enabled meanwhile, because the tunnel exposes the server to the public internet.